**Q: In my Claude Code status line, the spend percentage went up but the dollar amount stayed put. Why don't they agree?**

They update on different schedules. Behind a Claude apps gateway with spend limits, `rate_limits.spend_limit.used_percentage` comes with every API response. The fields `used_usd`, `limit_usd`, and `period` are fetched from the gateway by a separate request that Claude Code makes about every five minutes while you are sending requests. As a result, the dollar amounts can trail the percentage by about five minutes, and a brief mismatch between them is expected. The dollar fields require v2.1.284 or later on both Claude Code and the gateway.